**Q: Checking my understanding for a Flutter app on the Zoom Video SDK: I fetch whoever is already in the session when I join, and then refresh the list as people come and go?**

Yes, that matches the remote media rendering pattern in the partner-built Zoom plugin from the anthropics/knowledge-work-plugins repository. On session join, the app fetches the current users and renders the local preview plus the remote tiles, which are the video views of the other participants.

After that, two events drive the updates. When `onUserJoin` fires, the app refreshes the participant list and rerenders, and `onUserLeave` gets the same treatment. The fetch at join covers people who were in the session before you arrived, while the two events cover arrivals and departures from then on.